**Q: Does JAKALA reach Claude through one provider, or does it depend on the client?**

It depends on the client's infrastructure. JAKALA, a Milan-based data and AI company, uses Claude on Amazon Bedrock, Claude on Google Cloud Agent Platform, or the Claude Platform directly with the API, choosing whichever fits.

Marco Di Dio Roccazzella of JAKALA explained the reasoning in Anthropic's case study: "Most of our enterprise clients have already settled their AI procurement, security review, and data-governance frameworks around AWS or GCP. Going through Bedrock or Google's Agent Platform meant we inherited those controls. In regulated verticals, this collapsed a process that historically took months into weeks."